A market research firm's developer builds a viewer that replays how Claude produced a competitor briefing in claude.ai. The replay shows Claude handing off part of the work and getting an answer back, but none of the web lookups made in between.

The handoff went to a subagent, an agent to which Claude delegates work. For a chat that continues in a session in the cloud, the Compliance API's Get chat messages endpoint, available to Claude Enterprise organizations, includes the delegation, its result, and the files and artifacts that the subagent creates or sends.

The subagent's other tool calls, including connector and web calls, are in the remote session transcript, so the viewer should fetch that as well. They are not marked there as a subagent's. The replay may still be incomplete, because calls inside a skill or another subagent that a subagent runs are not always returned.